**Return values of `assess_risk_level`**

`assess_risk_level` is Anthropic's Python example of graded content moderation with the Claude API. Its prompt asks for a JSON object, which is parsed into `assessment` and unpacked into three results:

```python
risk_level = assessment["risk_level"]
violated_categories = assessment["categories"]
explanation = assessment.get("explanation")

return risk_level, violated_categories, explanation
```

The level runs from 0 (no risk) to 3 (high risk), and the explanation is optional. A larger system can act on the level, either filtering content automatically or flagging the comment for human review.